Before setting up Linked billing (beta) on Claude Platform, a developer needs an identity provider that can give the product's back end short-lived tokens, since those tokens establish the back end's identity. A provider missing from Anthropic's list of identity providers isn't a blocker as long as it is an OpenID Connect provider, because it can be added as a federation issuer. The mechanism that accepts these tokens is Workload Identity Federation.